Samir exported an encryption key in his shell profile months ago so that his server-testing tool would start without fuss. Now he is asking who else could read it.

He set `MCP_INSPECTOR_SECRET_KEY`, which puts the key for the secrets file of the MCP Inspector (v2) in the Inspector's environment. From there it is readable in several places:

- through `/proc/<pid>/environ`, by the same user or root;
- through `docker inspect` or `docker exec`, when the Inspector runs in a container;
- wherever it was stored for launching, such as a shell profile, an `.env` file or a Compose file.

Switching to `MCP_INSPECTOR_SECRET_KEY_FILE` narrows the exposure to whoever can read the key file. The Inspector has to read that file itself, so anything running as the same user can read it too. Samir must also unset the old variable, because the store refuses to work with both set.